**Reading old logs: how do I tell from the ID alone which kind of Agent Skill was used?**

*We recorded `skill_id` for each Claude Messages API call but dropped the other fields.*

The two ID styles are easy to tell apart. Anthropic's pre-built Agent Skills go by short names: `pptx`, `xlsx`, `docx`, and `pdf`. A custom Agent Skill, meaning one uploaded through the Skills API, has a generated identifier shaped like `skill_01AbCdEfGhIjKlMnOpQrStUv`.

A log line showing `docx` therefore came from an entry with `type` set to `anthropic`, and a long value beginning with `skill_` came from an entry with `type` set to `custom`. Take care not to confuse those with `skver_` strings, which are version IDs of custom Skills and go in the `version` field.